Moderators of a hobby forum use a Claude-based spam flagger, and the developer tuning it reports only that "v3 is best." A moderator asks why, since v4 caught more spam.

The Claude API eval hill-climbing loop (`/claude-api hillclimb`) answers that question in `narrative.md`, a file rewritten after every scored round. Its short summary paragraph must name the variant that is currently winning and explain the win in terms of the changes that were made. The model sentence for this paragraph reads:

> "v4 has the best recall, but v3's prompt tightening traded a little recall for precision and nets the higher overall score"

The sentence ties a specific edit, the prompt tightening, to its effect on the metrics and to the overall score. The material comes from each round's `vN/change.md` rationale and `vN/summary.json` result.